Configuring something by adjusting controls, seeing a live preview change, and then copying out a prompt that describes the choices is what an interactive HTML playground is for. Each one is a single self-contained file that works as an explorer. The skill that builds such files is called `playground`, titled "Playground Builder", and it ships in the playground plugin within Anthropic's claude-plugins-official GitHub repository.